After updating his coding assistant in mid-July 2026, Tomás noticed that his terminal sessions were starting on a different model, although he had never picked one himself. He builds logistics software, and his company reaches Claude through Google's Vertex.

Claude Code 2.1.207, released July 11, 2026, explains what he saw. That release changed the default model to Claude Opus 4.8 on three platforms: Bedrock, Vertex and Claude Platform on AWS. The default is the model that Claude Code uses when none has been chosen, so Tomás's Vertex sessions fell under the change.

To confirm that the update had reached his machine, he checked the installed version:

```
claude --version
```

A teammate who works through Bedrock or Claude Platform on AWS received the same Claude Opus 4.8 default with 2.1.207.